Access Transparency logs human access by Anthropic: an organization on Claude Platform gets one `anthropic_access` event for every time a person at Anthropic views its data. The feature has a boundary. Events are written only for access that Access Transparency covers, and its coverage doesn't extend to every piece of data that the organization has.